**Tool permissions for the Gmail connector**

**Tool permissions** set, tool by tool, how Claude may use the Gmail connector. Find them by opening your connectors at claude.ai/customize/connectors/yours and selecting **Gmail**. The options are:

* **Needs approval**: the starting value for tools that make changes.
* **Always allow**: Claude can use the tool without asking until you select **Needs approval** again.
* **Blocked**: the tool is turned off.

In the **Auto** permission mode, Claude can use even a **Needs approval** tool without asking unless an automated check flags the action as risky.